Before implementing a call to the Zoom Marketplace API, a developer should look up the exact scopes on the Zoom API Hub page for that operation. The reason is that Zoom defines scope names operation by operation, and the names are frequently granular. This advice appears in the notes of `marketplace-apps.md`, the Marketplace endpoint inventory that the Zoom plugin includes in the partner-built folder of the knowledge-work-plugins repository from Anthropic.